Technicians at an elevator-maintenance firm ask questions through a tool that saves Claude's best answers. When a similar question arrives, the tool wraps a saved answer in a `search_result` block and sends it in the `user` message. Since the upgrade to `anthropic-version: 2026-10-21`, some of these Messages API requests return a 400 error while others succeed.

The failing ones reuse a `text` block that still carries its `citations` array. Claude API version `2026-10-21` made a `text` block with a non-empty `citations` array in a `user` message return a 400 error. The rule covers blocks sent directly in the message and blocks nested inside a `search_result` block, so the wrapper gives no protection. The fix, in Python, drops the array before reuse:

```python
text_block.pop("citations", None)
```

On Amazon Bedrock, this API version is available only for Claude 4.7 and later models.